**Internet text and the tilt it can leave**

News articles and opinion pieces are part of the enormous volume of internet text that AI models read in order to learn. Patterns in that material can be absorbed along the way, and some of them may lean toward one side of an issue. A model that picks up such a pattern can end up favoring one perspective, which Anthropic, the maker of Claude, identifies as a possible origin of political bias in AI.